**Resuming a session that began on another provider**

Zanele started a refactoring session in Claude Code on one provider, and her team later moved her to another. When she ran `claude --continue`, Claude Code asked a question before going on. Her script, which resumes such a session with `-p`, simply stopped.

Both outcomes follow from Claude Code 2.1.359 (January 5, 2027). That release changed `--continue`, `--resume` and `/resume` to ask before continuing a session from another provider. With `-p`, Claude Code stops instead of asking.

To carry on with the older session, Zanele resumes it without `-p`, using `--continue`, `--resume` or `/resume`, and answers the question. Scripts that combine `-p` with `--continue` or `--resume` should expect a stop when the session came from a different provider.